**Binder Gauntlet: access prerequisites**

Binder Gauntlet is the guide and `binder-gauntlet` skill in Anthropic's `anthropics/life-sciences` repository for designing and checking de novo miniprotein binders. Its guide lists four access conditions, referring to the approving scheme simply as "the program". The organisation is approved under the program, the user belongs to the group that holds the grant, the program's model appears in the model selector, and the declared use case covers the work. In Claude Code, the user confirms the organisation first and then selects the program's model:

```
/status
/model <id>
```